**Q: Per-message effort on the Claude API: supported model list, please.**

Per-message effort is a `role: "system"` message with `content: []` and `output_config: {effort: ...}`, which changes effort for later turns without invalidating the messages cache. It needs the beta `mid-conversation-output-config-2026-07-01` and is listed for ten models:

- Claude Opus 5, Claude Opus 5.5 and Claude Opus 5.6
- Claude Sonnet 5.5 and Claude Sonnet 5.6
- Claude Fable 5.1 and Claude Fable 5.2
- Claude Mythos 5.1 and Claude Mythos 5.2
- Claude Haiku 5.5, with thinking on

Claude Opus 4.8, Claude Fable 5 and Claude Mythos 5 accept ordinary mid-conversation system messages but are absent from this list. The platform matters too, so confirm support for the one you deploy on as well as for the model.